**Joining and leaving a Zoom Team Chat channel**

To join a channel through the Zoom Team Chat API, send a POST request to the path below, and to leave the channel, send a DELETE request to that same path:

```
/chat/channels/{channelId}/members/me
```

The `{channelId}` placeholder identifies the channel. In the endpoint inventory that ships with the Zoom plugin for Claude (`references/team-chat.md` in anthropics/knowledge-work-plugins), the POST operation is named `joinChannel` and the DELETE operation is named `leaveChannel`.